**Q: My router sends easy tickets to Haiku 4.5 and harder ones to Sonnet 4.6, both with a 2,500-token system prompt. Haiku is the smaller model, so surely its caching threshold is lower?**

It's the reverse. Haiku 4.5 needs a 4096-token prefix for Claude prompt caching, while Sonnet 4.6 needs 1024. Your prompt caches on Sonnet 4.6 and silently doesn't on Haiku 4.5.

| Minimum prefix | Sonnet and Haiku models |
|---|---|
| 512 tokens | Claude Sonnet 5.6, Claude Sonnet 5.5, Claude Haiku 5.5 |
| 1024 tokens | Claude Sonnet 5, Sonnet 4.6, Sonnet 4.5, Sonnet 4 |
| 2048 tokens | Haiku 3.5 |
| 4096 tokens | Haiku 4.5 |

Verify the 512-token row against the prompt caching docs before you rely on it.